**Q: I've edited technical and government copy for years, so I care which standards a tool follows. I recall that the Writing Skills plugin in the Claude marketplace includes both ASD-STE100 and GOV.UK. Do I have that right?**

You do. The Claude marketplace listing for Writing Skills names both ASD-STE100 and GOV.UK among its measurable frameworks. It names three others with them: plain language, AP journalism and Orwell's rules. That makes five named frameworks, while the listing puts the plugin's total number of measurable frameworks at 9. Those 9 sit alongside 7 character voices, for 16 writing-style skills in all, meant for AI agents and supplied as portable SKILL.md files.